A design spec prompt for Claude in Claude Cowork works well when it does three things. It names the section order, so the output matches the review template with no reshuffling. It asks Claude to cite its sources for decisions, so nobody re-litigates what was already settled in Slack. And it explicitly asks Claude to flag contradictions, so conflicts surface before the review instead of during it.